**Decision guide: does the Shutterstock plugin for Claude match your project?**

Three questions help in judging whether the Shutterstock plugin, listed in the Claude Marketplace on claude.com, fits a piece of work.

**1. What kind of media do you need?** According to its listing, the plugin covers premium images, videos, music and sound effects, and it is meant "for any project". Someone assembling a short film who wants footage, a background track and a few sound effects needs three of those four categories. Someone illustrating a slide deck needs only the first.

**2. What do you want to do with the media?** The listing says that users can both search for these assets and download them, and it calls the result "fast, simple, and ready to use." A task that consists of finding and obtaining media matches that description.

**3. Which tools do you expect?** Under its "Tools" heading, the Shutterstock page names a single tool, `search`. No second tool appears in that list.

If the answers fit, the plugin can be added to Claude through the "Add to Claude" link on its Marketplace page, https://claude.com/marketplace/plugins/shutterstock. That link opens in a new tab.